**Q: I've configured SSO for plenty of tools. Beyond the technical setup, what should I line up so the Claude switchover goes smoothly?**

Three planning steps are recommended for a single sign-on (SSO) transition in a Claude or Claude Console organization. Schedule the implementation at a time that minimizes disruption. Make sure your IT team is prepared to support employees through the transition. Have a clear process in place for granting access to authorized users. The access process carries extra weight if you enable "Require SSO for Claude," because users who aren't added to the SSO application then can't reach their existing Free, Pro, Team, Max or Ultra accounts on your verified domain.